`@Claude` is the mention that starts a Claude Tag document review. You write a Slack message containing it and paste that message into the channel where the review belongs. Claude then pulls two things from the channel's connected tool: the documents being reviewed and the criteria they are judged against. While it works, it posts progress in the thread of your message, and the finished findings land in that same thread.